Native resolution, meaning a screenshot sent unscaled, is on Anthropic's list of resolutions to avoid for Claude computer use. The May 13, 2026 guide, which covers the Claude 4.6 family and Claude Opus 4.7, calls it the most common cause of poor click accuracy, unless the source images happen to be below the API's resolution limits already. The list also includes very low resolutions, below 960x540, because too much detail is lost for the model to identify small UI elements accurately.